A car-rental franchise has an internal "known problems" board. Last week an administrator recorded that one security control in the company's Claude organization is broken, and the developer wants the card to show that verdict and its author. His code finds nothing in the control's `attestation` field.

The board reads the Compliance API's Security posture results (`GET /v1/compliance/organizations/{organization_id}/security_posture`). An attestation is a person's recorded verdict on a control, and the value Failed (`control_failed`) is never returned there, whatever the kind of control. While it is in effect, only its consequence is visible. A manual control reports `status` and `rating` `failed`. An automatic control with a passing check also drops to `failed` for both fields. An automatic control whose check already fails keeps the check's own `status`, rated `failed`. To find the verdict itself, he can look in the Activity Feed, which records attestations that this response leaves out.